**Q: Why does the S&P Global tear-sheet skill write files to `/tmp` before the document exists?**

The files hold retrieved data along the way. At the start of its data-pulling step, the tear-sheet skill in the S&P Global plugin (anthropics/financial-services) tells Claude to create a directory for intermediate files:

```bash
mkdir -p /tmp/tear-sheet/
```

After each query step, Claude is to write the retrieved data immediately to the intermediate file or files named in the query plan, which is the list of retrieval steps in the audience's reference file. The instruction is explicit that writes should not be deferred. The skill's stated reason is that "data written to disk is protected from context degradation in long conversations."